A lever might not suit the workload, might be unavailable, might be part of the current setup already, or might promise little. In a measured, eval-based latency search on a Claude API workload, those cases are written as "doesn't apply here", "not available", "already in the baseline" and "small expected gain". Such a lever, meaning a candidate latency change, still gets a row in the options table, where the reason is mandatory and the status reads "not tried".